**Q: Just checking: for Zoom Video SDK sessions, RTMS needs a Video SDK App and a different payload ID than meetings, correct?**

Correct on both counts. According to the `zoom-rtms` skill in the partner-built Zoom plugin for Claude, Zoom Realtime Media Streams (RTMS) for Video SDK sessions uses a Video SDK App, whereas meetings and webinars use a General App. The payload identifies the session by `session_id` instead of the `meeting_uuid` that meetings and webinars carry. The webhook events have their own prefix as well: `session.rtms_started` and `session.rtms_stopped`. Once connected, the core signaling/media socket model is the one shared across RTMS products.